Priya is building an internal app in Python where a Claude agent scaffolds small websites. Her teammates complain that the scrolling event log doesn't tell them how far along the job is. She wants one status panel that stays current.

Todo tracking in the Python Agent SDK (`claude_agent_sdk`) fits. When a session has the task-tracking tools, Claude keeps a written todo list, and each change reaches the message stream as a structured tool call. For a live display, as opposed to a log of each event, she writes a `TaskTracker` class that holds a dict of tasks keyed by task ID and re-renders a summary on every change.

```python
class TaskTracker:
    def __init__(self):
        self.tasks: dict[str, dict] = {}
```

The tools are on by default only for Claude Opus 4.7, Claude Sonnet 4.6, Claude Haiku 4.5 and earlier models. On others she opts in, for example with `CLAUDE_CODE_ENABLE_TODO_TOOLS=1` in `env`.